TTLT and TTFT are the two latency metrics that the `/claude-api latency-optimize` workflow offers when tuning a Claude application. TTLT, time to last token, runs until the full task is finished, so every model call and every tool run in the task adds to it. TTFT, time to first output, ends at an earlier point: it stops when the first text or tool call appears, after any thinking. When the workflow asks "Which latency metric matters most?", it lists first whichever of the two fits the application.